**Serving a Claude Code marketplace as a single file**

When Claude Code downloads only `marketplace.json`, the plugin directories beside that file never arrive, and entries with `./` paths have nothing to resolve against. The fix is to describe every plugin's location with an object, using a type such as `git-subdir` or `github`:

```json
{
  "name": "formatter",
  "source": {
    "source": "git-subdir",
    "url": "https://github.com/your-org/monorepo.git",
    "path": "tools/formatter"
  }
}
```

This single-file fetch is what happens when the marketplace source, the object saying where the marketplace file comes from, has type `url`.